Beekeepers ask a hive-management app whether to split a colony now or wait two weeks. A bare "wait" leaves them guessing, so the developer has been writing stock justifications by hand and attaching one to each recommendation.

Streaming thinking summaries on the Claude API replaces those stock lines. The feature exists to show people how Claude reached its answer: a summary of Claude's thinking is displayed as it arrives, and the answer comes after it. In Python, the request goes through `client.messages.stream` with this parameter:

```python
thinking={"type": "adaptive", "display": "summarized"}
```

The app renders `thinking_delta` events as the explanation and `text_delta` events as the recommendation. Claude can skip thinking, so some replies have no summary. On Claude Opus 5.6 and Claude Sonnet 5.6 the summary appears after the reasoning ends, following a pause.